**From `"end_turn"` back to the script's output**

A `stop_reason` of `"end_turn"` appears on the last response of a workflow in which Claude Opus 5.6's code called your tools. The answer for the user is in a `text` block, for example a statement that the top 5 customers generated $167,500. Ahead of that text sits the record of the finished run. It is an object of type `code_execution_result` with four fields, `stdout`, `stderr`, `return_code` and `content`, and it forms the `content` of a `code_execution_tool_result` block. This layout is how programmatic tool calling on the Claude API ends, with `code_execution_20260120` or a later tool version.